The Claude Code workspace is a workspace that Anthropic creates automatically in a Claude Platform organization. Creation happens the first time a member of the organization signs in to Claude Code with a Claude Console account. Its purpose is isolation: Claude Code's API keys, usage and rate limits are kept apart from the organization's other workloads. A workspace in general is a division of an organization's API usage that separates projects, environments or teams.